The editor of a crossword-hint app closely read forty of its 3,000 test cases and found two wrong reference answers. He suspects more, and he considers pasting the entire file into one Claude API request to ask which cases look bad.

A per-case LLM auditor fits this job. It is the third tier of an eval audit, meant for case sets beyond a few hundred items. Every case goes to its own isolated model call with a tight audit prompt. Each call returns a structured verdict, such as JSON flags for `ambiguous` or `gold_suspect` (a reference answer that looks wrong) and an overall rating of `ok`, `review` or `broken`. The verdicts are then aggregated.

Cost scales with the set at roughly one cheap-model call per case, about 3,000 calls here, so whoever pays should be asked before the run.